**`OfCodeExecutionTool20260120` beside `OfTool`**

`OfCodeExecutionTool20260120` is the `anthropic.ToolUnionParam` member that declares the code execution tool used for programmatic tool calling in the Anthropic Go SDK. It goes in `Tools` next to the custom tool, which is wrapped in `OfTool`. The custom tool completes the setup by setting `AllowedCallers` to `[]string{"code_execution_20260120"}`. The Claude API asks for no beta header here.

```go
Tools: []anthropic.ToolUnionParam{
    {OfCodeExecutionTool20260120: &anthropic.CodeExecutionTool20260120Param{}},
    {OfTool: &anthropic.ToolParam{
        Name:           "lookup_order",
        Description:    anthropic.String("Look up an order by id. Returns it as JSON."),
        InputSchema:    anthropic.ToolInputSchemaParam{Properties: map[string]any{"order_id": map[string]any{"type": "string"}}, Required: []string{"order_id"}},
        AllowedCallers: []string{"code_execution_20260120"},
    }},
},
```